System messages, user messages and `tool_result` blocks each suit a different kind of file in a Claude request:

- A system message can hold an instruction file that only the developer controls.
- A user message can hold a file the user expects Claude to follow.
- A `tool_result` block is the sole place for an instruction file others can change (an `AGENTS.md` or `CLAUDE.md`), or stored memory, that the user would not expect Claude to trust.

The last rule covers the first version of the file too, not just later updates.